**A Compliance API project delete came back 403, so I'm marking the project as still present. Safe assumption?**

Not for two of the responses. For a project in the new projects experience, both of these can arrive after a previous call has already deleted the project:

* the 403 with `organization_compliance_restricted` in `error.details.error_code`
* the 403 with no error code, whose message can begin `Your API key can delete this kind of`

Neither one proves that the project exists. The first says as much: its message for a project delete states that the request cannot tell whether the project exists. Record the project's state as unknown until you have checked separately whether it is gone.